**Q: Go SDK, Claude message threads. A streamed turn was refused, but `thread.LastMessage()` shows the earlier answer. Bug?**

This is expected behavior for the helper in the message threads beta (`message-threads-2026-08-12`), which keeps a Claude API conversation on the server. The helper doesn't keep a turn that ends with `stop_reason: "refusal"`. After one, the last-message accessor still returns the previous turn's response, or nothing if the refusal came on the first turn.

Four SDKs work this way: C# (`thread.LastMessage`), Go (`thread.LastMessage()`), Java (`thread.lastMessage()`) and PHP (`$thread->lastMessage()`). In those languages, read the refusal from the stream's events as you consume them. Code that checks only the accessor after streaming would miss the refusal and could show the user the prior turn's reply a second time.